**Q: My company already runs everything on Google Cloud. Can I call Claude through our own project, and if so, who is actually running the model?**

Yes. Claude Models on Google Cloud (Anthropic managed) is built for this. You call Claude through your own Google Cloud project, and the work is split between the two companies. Anthropic operates the Claude API. Google Cloud handles access, which means you sign in with your Google credentials.

After the project has been set up and your account has been given access, a few lines of Python are enough to get a first reply. Claude Code can use that same project as well, and you connect it with three variables in its settings file.